Where do the changes go? An office administrator who fills in vendor forms asks this before editing a PDF through a chat. She does not want to finish her work and then hunt for a separate copy to put back in her folder.

The marketplace listing for Nutrient PDF Editor, a plugin for working with PDFs from Claude, answers her question. It states that "every edit saves straight back to the file on your machine, without leaving the chat." So when she highlights a passage or completes a field through the plugin, the listing says the edit is written to the PDF on her own computer, and she stays in the Claude conversation the whole time.

She can install the plugin through "Add to Claude" on its page in the Claude marketplace.